A Claude API ramp limit, the cap on how fast an organization's token usage on a model can grow, moves down as well as up. Because it is based on the highest per-minute usage in the recent past, it comes back down after a period of lower usage. The decline has a floor, known as the starting amount. The ramp limit never falls beneath that amount, even for a model that the organization hasn't called recently.